Editing `runner.Params` in the Claude API Go SDK's beta tool runner (`BetaToolRunner`) affects later requests only. It has no power over a tool call that Claude has already made: the runner still runs those tools and appends their results. A developer who needs to stop a pending call uses an approval gate instead, meaning a check placed in the tool's handler before the work, which returns an error when the call is refused.